A dropdown in a weather-alerts dashboard lets staff pick the model for an agent that runs unattended every morning. The developer wants to offer only choices that will work.

The unattended runs are scheduled deployments in Claude Managed Agents, a beta feature (header `managed-agents-2026-04-01`) that starts sessions on a cron schedule. The supported models are:

- **Fable:** `claude-fable-5-2`, `claude-fable-5-1`, `claude-fable-5`
- **Mythos:** `claude-mythos-5-2`, `claude-mythos-5-1`, `claude-mythos-5`, `claude-mythos-preview`
- **Opus:** `claude-opus-5-6`, `claude-opus-5-5`, `claude-opus-5`, `claude-opus-4-8`, `claude-opus-4-7`, `claude-opus-4-6`, `claude-opus-4-5-20251101`
- **Sonnet:** `claude-sonnet-5-6`, `claude-sonnet-5-5`, `claude-sonnet-5`, `claude-sonnet-4-6`
- **Haiku:** `claude-haiku-5-5`, `claude-haiku-4-5-20251001`

That makes twenty entries for the dropdown. Two IDs carry a date suffix, `claude-opus-4-5-20251101` and `claude-haiku-4-5-20251001`, and she copies them in full.